# Troubleshooting: a Claude Agent SDK hook seems to do nothing

Hooks in the Claude Agent SDK (TypeScript and Python) combine an event, an optional matcher pattern and a callback. Three different problems can look like a hook with no effect.

**Symptom: the callback never runs.** Work through these checks:

- Event names are case-sensitive. `PreToolUse` is valid and `preToolUse` is not.
- The matcher has to fit the value that the event filters on. `PreToolUse` filters on the tool name, while `SubagentStop` filters on the agent type.
- An agent that reached its `max_turns` limit may not fire hooks.

**Symptom: the matcher won't select files.** On tool events a matcher sees only the tool name, never file paths or other arguments. Move the path test into the callback, as in this TypeScript hook:

```typescript
const myHook: HookCallback = async (input, toolUseID, { signal }) => {
  const preInput = input as PreToolUseHookInput;
  const toolInput = preInput.tool_input as Record<string, unknown>;
  const filePath = toolInput?.file_path as string;
  if (!filePath?.endsWith(".md")) return {}; // Skip non-markdown files
  // Process markdown files...
  return {};
};
```

**Symptom: the callback starts, but its result is ignored.** It may have run out of time. Claude Code cancels a callback that exceeds its timeout and discards the output. With no explicit setting, most events allow 600 seconds. `UserPromptSubmit`, `Interrupt`, `PreModelSwitch` and `PostModelSwitch` allow 30 seconds, and `MessageDisplay` allows 10. `SessionEnd` callbacks, which only the TypeScript SDK can register, run under a shorter SessionEnd timeout budget of 1.5 seconds by default. To give slow work more room, raise the `timeout` field on the hook's `HookMatcher`, which is measured in seconds.